Custom widgets in Claude for iOS (made by Claude in a chat, in beta on Pro, Max, and Ultra) are affected when a user disconnects an app or turns off its connector. A widget that uses that app or connector loses its saved data. A widget that gets the app's content from a scheduled task loses its data if Claude also listed that app in the widget. The task keeps running, and its last content comes back when the user connects the app again and opens the Claude app.